**`oauth_scope` in Update Federation Rule**

The `oauth_scope` body parameter of the Claude API's Update Federation Rule endpoint replaces the space-separated OAuth scopes granted on tokens that the rule mints. With an OAuth token, you can set it to `workspace:developer` or `workspace:inference`, and you can manage rules whose `oauth_scope` is one of those two. For other scopes, such as `org:admin`, you may need a Console session.

```json
{
  "oauth_scope": "workspace:inference"
}
```